A width of 1280 and a height of 720 make up the default virtual camera frame for a Zoom App running in Layers API camera mode. To size its layers to the actual frame, the quick start in the Zoom plugin (Anthropic's knowledge-work-plugins repository) reads both dimensions from the object that `zoomSdk.config()` returns and uses those two numbers only as fallbacks. The property holding the frame size sits under `media` and is named `renderTarget`.

```javascript
const rtWidth = config.media?.renderTarget?.width || 1280;
const rtHeight = config.media?.renderTarget?.height || 720;
```